The BoldTrail plugin for Claude can send a text or an email to a contact in the user's BoldTrail account. Texts and emails are sent immediately, pending the user's review and approval. Scheduling texts and emails is not currently supported, and bulk messaging is not available through the plugin.